**Limiting what a pipeline agent can reach**

An agent working unattended in CI should not hold production credentials by default, and the tokens it does carry should be narrowly scoped and expire quickly. It should also run inside a container whose network access follows a policy. When Claude Code runs jobs in a CI/CD pipeline, these three controls (containers under a network policy, short-lived scoped tokens, no default production access) form its sandbox.